After deleting a Claude chat through Anthropic's Compliance API, a caller can check two things in the reply: that the deletion happened, and which chat it applied to. Confirmation comes from the constant `"claude_chat_deleted"`, the default of the optional `type` field. The deleted chat's ID comes as a string in `claude_chat_id`, shown here with a placeholder:

```json
{
  "type": "claude_chat_deleted",
  "claude_chat_id": "<ID of the deleted chat>"
}
```

Both fields belong to the object named `ChatDeleteResponse`.